**A usable Claude feature is not necessarily a BAA-covered one**

After a Claude Enterprise organization turns on HIPAA, some features remain usable even though the Business Associate Agreement (BAA) doesn't extend to them, and others are switched off. Being able to open a feature is therefore no sign that protected health information (PHI) may go through it, since PHI belongs only in covered features. Administrators handle this by learning each feature's status and setting up the workspace to match. The three statuses in the HIPAA-ready Enterprise offering are "covered by the BAA," "available but not covered," and "disabled."